Three failures cause experienced professionals to stop treating an AI roleplay as a serious exercise: the persona slips out of character, its objections are unrealistic, or its answers are generic. For that reason conversational intelligence outranked even response speed in real-time practice. This was the finding of the team at Yoodli, the Claude-based platform where enterprise teams rehearse high-stakes conversations, as told in Anthropic's case study.